# Decision guide: Claude Opus 5.6 or Claude Sonnet 5.6

Claude Opus 5.6 is the current Opus and the default model on the Claude API. Claude Sonnet 5.6 is the current Sonnet. The two share their limits and most recent behavior changes, so the choice turns on a few differences. Prices below are per million tokens (MTok).

| | Claude Opus 5.6 | Claude Sonnet 5.6 |
|---|---|---|
| Succeeds | Claude Opus 5.5 | Claude Sonnet 5.5 |
| Input / output | $4 / $20 | $2 / $10 |
| Cache reads | $0.20 | $0.10 |
| Context window | 1M | 1M |
| Max output | 128K | 128K |
| Thinking | Always on | Can't be turned off |
| Default effort | `medium` | `medium` |

**Is price the deciding factor?** Claude Sonnet 5.6 costs half as much as Claude Opus 5.6 on input, output and cache reads. Each model kept its predecessor's price.

**How is data retention configured for the organization?** Claude Opus 5.6 requires 30-day data retention, unless Anthropic has authorized the organization to use it with zero data retention. Claude Sonnet 5.6 has no retention requirement, although it inherits the other changes that came with Claude Opus 5.6.

**Must requests run without thinking?** Neither model allows it. On Claude Sonnet 5.6, the `between_tools` thinking type returns a 400. Its default effort, the setting that controls how hard the model works, also dropped to `medium` from the `high` default of Claude Sonnet 5.5.

**Does the workload depend on a dropped feature?** Switching between these two models does not help. Both lack 300K batch output and the `computer_20251124` computer use tool, and that tool is absent even on Amazon Bedrock. Both also lack fast mode, unless Anthropic's docs list it for the model.